**I'm writing allow rules for a default-deny cluster. Does the tunnel chart's certificate renewal pod need to reach Anthropic?**

Its required connections don't include Anthropic. With default-deny egress, you write your own rules for the other pods of the Claude Enterprise MCP tunnel Helm chart, selecting them by the `app.kubernetes.io/component` label. Pods labeled `cert-renew` need two connections: DNS and the Kubernetes API server.

The pods labeled `setup` are the ones that need a path outward. Allow them DNS, the Kubernetes API server, and either `api.anthropic.com` on port 443 or your forward proxy.